A shop owner who does her own purchasing has read Claude's recommendation on three anodizing quotes but is not ready to commit. She wants to keep things moving without locking herself in. The supplier-quote-request skill of Claude for Manufacturing hands the recommendation back to the buyer with a next-step question, which ends the reply and appears second on the comparison page: "Pursue <supplier>, look into the alternatives, or ask the suppliers to clarify?" The placeholder is filled with the supplier's name. Choosing one of the three options is a preference about what to do next, never a selection or an award. The owner can ask for clarification or look at the alternatives freely, because a selection is recorded only when she says she is going with a bid and gives her name.